**In Python, my resume code for `pause_turn` builds a `tool_result` for the search, but I have nothing to put in it. What am I missing?**

No `tool_result` belongs there. Web search is run by the Claude API, and `pause_turn` only means that the API paused its own loop. With the Anthropic Python SDK, resend the original user message followed by the paused content, and add no new user message:

```python
messages = [
    original_user_message,
    {"role": "assistant", "content": response.content},
]

continuation = client.messages.create(
    model="claude-opus-5-6",
    max_tokens=4096,
    messages=messages,
    tools=[{"type": "web_search_20250305", "name": "web_search", "max_uses": 10}],
)
```

In this snippet, `response` is the paused response and `original_user_message` is the user message from the first request. The model, `max_tokens` and `tools` match that first call. Check `continuation.stop_reason` too, because the turn can pause again.